**Turn nine fails although the request code never changed**

An MCP server or plugin connected between two turns, a deploy restarted the process, or a saved chat was reloaded and re-rendered. Any of these can alter `tools`, `system` or `messages` mid-conversation without touching the function that builds requests. Truncation, compaction, reminder or context injection, media handling, sub-agent transcripts and model switches can do likewise. On Claude Opus 5.5 and other models that bind `thinking` blocks to prior content, such changes are edits that break preserved thinking, so all these paths belong in the audit.